**Design note: why hillclimb results are nested by case, variant and rep**

The row format in hillclimb's `state.json` (state schema v2, the handoff from an adapter to the `report.html` renderer) keeps every individual run instead of a single total per variant. This note traces how that layout supports the statistics.

*Case level.* One eval case is an `Example`. It must have a string `id`, a string `prompt` and a `results` map typed `{ [variant_id]: RepResult[] }`. A variant's array is allowed to be empty.

*Rep level.* Each repeated run is a `RepResult`. Its `scores` object maps metric ids to numbers. The `rep` index is optional, starts at 0, and falls back to the position in the array when omitted.

```json
{
  "id": "sql-join-04",
  "prompt": "List customers with no orders.",
  "results": {
    "baseline": [{ "scores": { "correct": 0 } }, { "scores": { "correct": 1 } }],
    "v1":       [{ "scores": { "correct": 1 } }, { "scores": { "correct": 1 } }],
    "v2":       []
  }
}
```

*What the nesting enables.* Because all variants' reps sit under the same case, they can be compared within it. A `PairedDelta` takes each case present in both variants, subtracts the reference's rep mean from the variant's rep mean, and builds a confidence interval over those differences. The case above contributes 1.0 − 0.5 = 0.5 for `v1` against `baseline`.

*The alternative.* One could instead compare two `SplitScore` intervals, each computed for a variant alone. That test is weaker, since variance between cases stays in both intervals, whereas pairing cancels it. Two variants can therefore show overlapping unpaired CIs and still have a paired delta that is clearly different from zero.